# Code review: "Add Claude Code setup for the async migration"

**Comment 1, on `.claude/agents/worktree-worker.md`**

```
---
name: worktree-worker
model: haiku
---
```

This subagent is meant to run ten at a time on a batched change, but nothing here asks for isolation. Claude Code runs a subagent in an isolated worktree when its frontmatter includes `isolation: worktree`, and large batched changes are where that setting is especially powerful. Please change the file to:

```
# .claude/agents/worktree-worker.md
---
name: worktree-worker
model: haiku
isolation: worktree
---
```

**Comment 2, on the launch instructions**

The draft says only "run the migration in parallel." Once the agent above exists, a plain-language prompt does the job, and it should state the batching, the agent count, the testing and the deliverable. Suggested text: *"Migrate all sync IO to async. Batch the changes and launch 10 parallel agents with worktree isolation. Each agent should test its changes end to end, then put up a PR."*

**Comment 3, on the custom skill**

The skill was committed as `.claude/migration-check.md`. A Claude Code skill is built by adding a file named `SKILL.md` under `.claude/skills/<name>/`, so move it to `.claude/skills/migration-check/SKILL.md`.

**Comment 4, on the plugin list**

The list presents the iMessage plugin and the "ralph-wiggum" plugin as equivalent, and they are not. iMessage ships in the official `claude-plugins-official` marketplace, whereas "ralph-wiggum" is a community plugin that Anthropic has not reviewed or sanctioned. Our environment is managed, so add a line telling people to check with the administrator before installing third-party plugins.

Requesting changes on all four.